**Session notices in VS Code and Desktop's Code tab (Claude Code 2.1.332)**

Claude Code 2.1.332 added two session messages to VS Code and to Desktop's Code tab. The first is a warning shown when part of a session couldn't be saved, and it explains how to save it with `/compact`. The second is a notice shown when a resumed session's earlier messages weren't loaded, something the terminal was already displaying before this release.